**Blank rows and odd titles in a job card**

A podcast-archive app renders a card for each background transcript-tagging job. One card crashed on a missing subtitle, another had no steps, and the developer's attempt to match titles against a fixed list keeps failing.

The cards are built from `workflow_run.created`, the event Claude Managed Agents (beta) sends when an agent starts a workflow run (an execution of its program for running many agents). The `phases` list of named stages is always present, but it can be empty. A `description`, on the run or on a phase, is `null` when the workflow gives none.

Names and descriptions of the run and its phases are text the model wrote, so they can repeat words from your request. A run's `name` may also be server-assigned. Display them as labels, and identify runs by `workflow_run_id`.